`BetaManagedAgentsBedrockAgentListItem` is the object that represents an agent when agents are listed in the beta Claude Managed Agents API for Amazon Bedrock. It carries only a limited set of fields, and fields such as `system`, `tools` and `metadata` are not among them. Reading those requires retrieving the agent by its `id`. For a version that is not the current one, the retrieval also needs `version`.